**Translating two settings into YAML**

Yusuf, a platform engineer, keeps all Spring configuration in YAML. A colleague handed him two lines in properties format for a Java weather server, and one of them has nothing after the equals sign, which looks to him like a typo.

It is intentional. The Spring AI Java weather server for the Model Context Protocol (MCP), which runs over STDIO (standard input and output), is configured in `application.properties` like this:

```bash
spring.main.bannerMode=off
logging.pattern.console=
```

The first line switches banner mode off, and the second leaves the console logging pattern empty. The equivalent `application.yml` spells the banner key `banner-mode`:

```yaml
logging:
  pattern:
    console:
spring:
  main:
    banner-mode: off
```

Yusuf should leave `console:` without a value. He also needs to ensure that no configured logging library writes to stdout, because that corrupts a STDIO server's JSON-RPC messages.